Even after all direct writes to a memory store are denied on Claude Platform on AWS, its contents can change by an indirect path. Attaching a store to a session uses `read_write` access by default, and the session's agent can then write to it. The AWS IAM action that keeps this path available is `aws-external-anthropic:CreateSession`. It sits outside the four actions whose denial blocks the write routes under `/v1/memory_stores`: `CreateMemoryStore` for `POST /v1/memory_stores`, `UpdateMemoryStore`, `ArchiveMemoryStore` for `POST /v1/memory_stores/{id}/archive`, and `DeleteMemoryStore` for `DELETE /v1/memory_stores/{id}`.